An invoice-processing tool built on the Claude API has been untouched for months. Before resuming work, Tomasz wants to know whether anything on the platform has been added or altered since his last commit. Searching forum threads has given him rumors without dates.

The Claude Platform release notes are the place to check. They record additions and changes to models, features, parameters and defaults, and the entries carry dates:

```bash
curl https://platform.claude.com/docs/en/release-notes/overview.md
```

Like other platform.claude.com docs URLs ending in `.md`, this one returns Markdown. The dates let Tomasz start from the day of his last commit and read forward. He should look at entries about defaults as well as new models and parameters, since a default is the value that applies to any setting his code leaves unspecified.